After running an eval on a Claude game-dialogue generator, a studio programmer starts writing an HTML page by hand to list the cases and their scores.

The claude-api skill already handles this step, and its eval workflow rules out a hand-rolled HTML index. Two report builders belong in the skill's `shared/evals/report/` directory. `build-report.mjs` is the full viewer, which is usually absent because it is not extracted with the skill. `build-report-lite.mjs` is always extracted and produces one static `report.html`.

Both read the same flow directory, `.claude/hillclimb/<flow>/`, the project folder holding the eval's variant results, and both write the same `trajectory/scores.tsv`. The choice depends on what is on disk: the programmer runs the full builder if it exists in the extracted skill directory and the lite one otherwise, using `node` or `bun`.